Running the Model Context Protocol (MCP) project involves websites, documentation hosting, CI/CD, deployment, package publishing access, domains, DNS and certificates. Alongside these are compute, storage, credentials and other infrastructure that MCP needs today or adopts in the future. Upkeep adds monitoring, upgrades, recovery, changes of ownership and removal of unused resources. These three areas, named hosting and publishing, supporting resources and maintenance, are in scope for the MCP Infrastructure Working Group.